`invalidate()` and `forceRefresh()` are two methods on `TokenBroker`, the access token cache in the Zoom plugin's orchestration guide for Claude. The first empties the cached access token and sets `expiresAt` to 0. The second calls `invalidate()` and then returns the result of `getToken()`, the method that supplies tokens and refreshes them when needed.

```ts
invalidate() {
  this.state.accessToken = '';
  this.state.expiresAt = 0;
}

async forceRefresh(): Promise<string> {
  this.invalidate();
  return this.getToken();
}
```